"Optimizing for cost and intelligence," Anthropic's guide to balancing spend and quality on Claude Platform, reports measurements from benchmark runs that Anthropic carried out internally. The exception is any benchmark whose reference entry says otherwise. Its costs are stated in US dollars and, unless a note says differently, use the list prices that were in effect at the time each benchmark ran. A reader comparing two results should therefore check each reference for its run date and for any note about who ran it or how it was priced.